**Copying a conversation or launching an in-session subagent in Claude Code**

Two needs were split across two commands on July 17, 2026, in Claude Code version 2.1.212. A user who wanted an in-session subagent, previously launched by forking, was directed to `/subtask`. A user who wanted a copy of the conversation running as a separate background session, listed on its own row in `claude agents` while work continued in the foreground, used `/fork`.